Samuel's farm-advice app began with only a weather lookup, so his code called that function for every request from the model. Since he added a headlines lookup, news requests crash because they have no location.

When an application offers several tools through the Claude API, each `tool_use` block says which tool Claude wants in `name` and holds the arguments in `input`. The application dispatches on the name. The Claude Cookbook's Python example for Claude Sonnet 5.5 (`claude-sonnet-5-5`) does it this way, with `weather` and `news` as the application's own functions:

```python
if tool_use_block.name == "weather":
    tool_result = weather(tool_use_block.input["location"])
elif tool_use_block.name == "news":
    tool_result = news(tool_use_block.input["topic"])
else:
    tool_result = {"error": "Unknown tool"}
```

Each branch reads the argument that its tool's `input_schema` requires. The final branch covers an unrecognized name by producing `{"error": "Unknown tool"}`, which goes back to Claude as the tool result.